Claude holds back all requests to a Claude Enterprise MCP tunnel whose page in claude.ai says that it still lacks a certificate. Consider a connector whose tunnel client is connected and whose tunnel belongs to the right organization, but which lists no tools. The certificate is the next thing to examine, ahead of the connector URL's subdomain and path. The label that signals this state on the tunnel's page is **Needs certificate**.